Naming conventions are changing at a solar-panel quoting company, and the machine identity that deploys its estimate assistant will go from `ci-bot` to `quotes-ci`. The developer assumes that this is a one-word edit. A federation rule, which lets pipeline runs act as that identity, still points at it.

With the Anthropic Terraform provider on the Claude API, renaming an `anthropic_service_account` replaces the account. The API refuses to archive the old account while a federation rule targets it. A service account that a rule targets should therefore have its replacement created before the old one is removed:

```hcl
resource "anthropic_service_account" "ci" {
  name        = "quotes-ci"
  description = "Deploys the estimate assistant from CI."

  lifecycle {
    create_before_destroy = true
  }
}
```

The rule's `target` refers to the account through `anthropic_service_account.ci.id`.